The measuring budget is one of two sums of money in a measured latency search, the staged comparison on an eval of many latency changes (levers) for a Claude API workload. It is set in dollars and in time, and it pays for the testing. The other sum is the cost limit per task, which is needed because the plan puts paid levers on the table. These are two separate decisions, so approving the measuring budget leaves the cost limit per task unset.